Working only from a terminal, Kofi needs a fresh Google Cloud encryption key for the Claude-based subtitle editor he maintains, and his project has nowhere to hold keys yet.

He is doing the Google Cloud half of customer-managed encryption keys (CMEK), where he creates a Cloud KMS key that Anthropic will be allowed to use. The gcloud CLI does it in two commands. The first makes a key ring and can be skipped when one exists to reuse.

```bash
gcloud kms keyrings create <your-keyring-name> \
  --project=<your-project-id> \
  --location=<region>

gcloud kms keys create <your-key-name> \
  --project=<your-project-id> \
  --location=<region> \
  --keyring=<your-keyring-name> \
  --purpose=encryption \
  --protection-level=hsm \
  --labels=anthropic-org-<ORGANIZATION_UUID>=true
```

`<region>` is the key's location, such as `us-east5`, and `<ORGANIZATION_UUID>` is his Anthropic organization ID in lowercase. Anthropic strongly recommends HSM, and dropping `--protection-level=hsm` yields software protection. Granting Anthropic's service account access comes next.